# Timeline: selected changes from Claude Code 2.1.309 to 2.1.310

Claude Code is Anthropic's agentic coding tool, used in the terminal, in an IDE, or by tagging @claude on GitHub. This timeline follows five changes across two releases.

**2.1.309**

- The `/claude-api` skill began offering API tracing next to SDK tracing when asked to add OpenTelemetry. It also started checking the live docs before calling a feature unsupported, and it was updated to reflect that OpenTelemetry destinations can be managed with service account keys and Workload Identity Federation tokens.
- The bundled dataviz skill accepted APCA as a measure of text contrast, while keeping WCAG 2 ratios where AA conformance is required. Its palette validator scripts gained `apca(text, background)`, and the skill was updated to say whether a label inside a colored chart fill should be white or near-black.
- Edit and Write became faster in the VS Code chat panel. The wait for new problems after each edit fell to 0.75 seconds in most cases, from 1 to 1.5 seconds.

**2.1.310**

- The Monitor tool and plugin monitors reached Bedrock, Vertex, and Foundry, along with sessions where telemetry or nonessential traffic is disabled. Long foreground sleeps were blocked in those places as well.
- Enterprise custom roles gained permissions for Claude Code cloud sessions and for Remote Control, giving Owners role-by-role control over each. Switching either on in admin settings began to ask for confirmation and to list the custom roles holding that permission.